**Q: For a Claude cookbook intro, I figured the best opening is a rundown of the components we're going to build. Would the cookbook-audit checklist agree?**

It would not. The checklist in the cookbook-audit skill (anthropics/claude-cookbooks) says an introduction should focus on the value delivered, not the machinery built. It expects the introduction to hook the reader with the problem being solved in 1-2 sentences, then explain why that matters in another 1-2 sentences. The learning objectives follow as bullet points, 2-4 of them, written as TLOs or ELOs (Terminal Learning Objectives and Enabling Learning Objectives). A single sentence on broader applications is optional. For the details, the checklist points to Section 1 of `style_guide.md`.